# Code review: a Python loop that answers Claude's parallel tool calls

The code under review handles a Claude API response from `claude-opus-5-6` that holds several `tool_use` blocks, stored in `tool_uses`. The application's helper `run_tool` returns a success flag and an output.

```python
messages.append({"role": "assistant", "content": response.content})
for tool_use in tool_uses:
    ok, result = run_tool(tool_use)
    messages.append({"role": "user", "content": [
        {"type": "tool_result", "tool_use_id": tool_use.id, "content": result}
    ]})
    if not ok:
        break
```

**Finding 1: results are split across messages.** Each iteration appends its own user message. Results for one assistant turn belong together in the single user message that follows it, each tied to its call through `tool_use_id`.

**Finding 2: `break` leaves calls unanswered.** Stopping after a failure is acceptable, but a skipped call still needs a `tool_result`, marked `is_error: true` with a short explanation.

```python
tool_results = []
failed = False
for tool_use in tool_uses:
    block = {"type": "tool_result", "tool_use_id": tool_use.id}
    if failed:
        block["is_error"] = True
        block["content"] = "Not executed: an earlier call failed."
    else:
        ok, block["content"] = run_tool(tool_use)
        if not ok:
            block["is_error"] = True
            failed = True
    tool_results.append(block)

messages.extend([
    {"role": "assistant", "content": response.content},
    {"role": "user", "content": tool_results},
])
final_response = client.messages.create(
    model="claude-opus-5-6", max_tokens=1024, messages=messages, tools=tools
)
```

The follow-up request passes the same `tools` as the first one. Should anyone later add a text note to the results message, it has to come after every `tool_result` block.

**On the approach.** Manual handling is justified here because the loop has custom ordering and error handling. An application without such needs can let the SDK Tool Runner process multiple calls and format their results.